Amazon Bedrock does not support two Claude Managed Agents tools, `web_fetch` and `web_search`. An agent configured through the beta Managed Agents API for Amazon Bedrock therefore gets neither of them from the agent toolset. What remains in that toolset is `bash`, `read`, `write`, `edit`, `glob` and `grep`, and those six are the entire contents of `agent_toolset_20260401` on Bedrock.